`remove` on `client.organization.plugins.installation_settings` takes the target as its positional argument and `plugin_id` as a keyword. In the Python SDK it deletes one installation setting of an organization-owned plugin through the Plugins API, which is limited to Claude Enterprise organizations and needs the `write:plugins` scope for this call.

```python
client = anthropic.Anthropic()

removed_setting = client.organization.plugins.installation_settings.remove(
    "rbac_group_01F3xQqQzXyWvUtSrQpOnMlK",
    plugin_id="plugin_01Hq3vX8kZcN2mB7pR4tY9wL",
)

print(f"plugin_id: {removed_setting.plugin_id}")
```